**Why the supplier-quote-request skill concentrates on the package**

The `supplier-quote-request` skill belongs to the Claude for Manufacturing plugin, which Anthropic publishes in its `claude-plugins-official` GitHub repository. A request for quote, or RFQ, usually arrives from a customer who wants the plant to price a job. This skill points the RFQ the other way: the plant is the one asking, and its suppliers are the ones quoting.

The skill starts from one principle: "The quality of the package determines the quality of the bids." By its account, a vague request produces defensive pricing, responses that cannot be compared, and a second round of questions that costs two weeks. Most of its work therefore goes into making the package complete. Where that is impossible, it lists everything missing and says where each item should have come from.

A complete package has several parts. The drawing and specification go in at the verified current revision. The demand picture covers history, open demand and forecast volume. The quality clause list is attached at its current revision, and the commercial terms come from the plant's standard. The package also fixes a response schedule and mandates a response format, so that the bids coming back are comparable by construction.

Once the package exists, the skill carries the sourcing event toward a decision, with a fixed division of labor. Claude is instructed to draft, track, compute and recommend. The buyer sends every email and makes the call. The skill states that it never sends, never awards and never closes on a quiet supplier, and that nothing goes to a supplier, and nothing is awarded or ordered, except by the buyer.